The monday.com plugin is the official monday.com plugin for Claude Cowork. Its entry appears in the Claude plugin marketplace at claude.com/marketplace/plugins/monday-com, under the name "monday.com". That entry opens with the line "The official monday.com plugin for Claude Cowork" and goes on to say that the plugin manages monday.com boards, items, docs and forms.